**What comes back after canceling a Message Batch?**

A successful POST to `/v1/messages/batches/{message_batch_id}/cancel` on the Claude API answers with a description of the batch. The example 200 response carries an `id` such as `msgbatch_013Zva2CMHLNnXjNJJKqJ2EF`, the timestamps `archived_at`, `cancel_initiated_at`, `created_at`, `ended_at` and `expires_at`, plus `processing_status`, `request_counts`, `results_url` and a `type` of `"message_batch"`. On the beta Cancel a Message Batch endpoint, this returned object is called `BetaMessageBatch`.